**Approving every single change**

A computer science student named Priya is using Claude Code on her capstone project. She has to explain the code to her examiners later, so she doesn't want a file to change or a command to run without her seeing it first.

Manual mode fits her need. It is one of Claude Code's permission modes, the settings that decide how much oversight a user keeps while Claude works. In Manual mode, Claude asks for permission each time it wants to edit a file, and again each time it wants to run a command. That keeps Priya in the loop at every step. To select it, she presses Shift + Tab, which cycles through the modes, until she reaches Manual mode.